**`model`, `fallback_model` and `betas` (Python Agent SDK)**

`model` in `ClaudeAgentOptions` of the Claude Agent SDK for Python takes a Claude model alias or a full model name. `fallback_model` names the model to use if the primary model fails, and it accepts a comma-separated list. Both are `str | None` and default to `None`. `betas`, a `list[SdkBeta]` with the default `[]`, lists the beta features to enable.

```python
from claude_agent_sdk import ClaudeAgentOptions


def build_options(primary: str, backup: str) -> ClaudeAgentOptions:
    return ClaudeAgentOptions(model=primary, fallback_model=backup)
```